**Claude refused before finishing even one content block, yet I got a resumption token. What happens if I use it on another model?**

The other model starts the turn from the beginning. With Resumable Messages on the Claude API (beta, header `resumption-2026-10-08`), a retry after an `available_on_other_model` refusal restarts in two cases: no block completed, as in your situation, or blocks did complete but you sent none of them in `messages`.

A restart means server tools can run again, even ones that already ran earlier in the turn. Discard any blocks that the turn produced, and send `container` the same way the first request of the turn did. The retry still has to go out within 5 minutes, with `resumption.token` set and `fallbacks` left out.